A writer who wants a particular passage critiqued or revised can highlight it and tag the AI in a comment, while a writer who wants a broader view can get high-level feedback on the document that points out weak arguments and proposes improvements. Anthropic's case study lists both among the ways the writing platform Lex puts Claude to use.